To test a diagnosis on an already resolved incident, Anthropic's On-Call Kit withholds the discussion thread and the resolution and supplies only the triggering alert or first message, which is what was knowable at detection time. That blinded input goes to the kit's `triage` skill, which runs against real connections in read-only mode and writes the diagnosis just as it would have posted it. Blinding and the live run are the second and third steps of the replay protocol in `eval/replay.md`.